Mei leads an iOS team and is writing a retrospective. She wants the date her developers were first allowed to use Claude inside Apple's development environment, and digging through old chat threads has turned up nothing reliable.

The Claude Compliance API keeps that change on record. Results from `GET /v1/compliance/activities` include `ClaudeOrganizationSettingsUpdated` activities, and the object to find in the `updates` array has the type `claude_in_xcode_enabled`. It records a change to the organization setting that lets members use Claude in Xcode.

```json
{
  "type": "claude_in_xcode_enabled",
  "previous_value": false,
  "current_value": true
}
```

`previous_value` is the state before the change and `current_value` the state after it. Both are optional, and each is a boolean or null. The activity's optional `created_at` field gives Mei the date.